**Comparison: what 2.1.116 and 2.1.117 of Claude Code each changed**

Two consecutive entries in Anthropic's Claude Code changelog worked on some of the same areas, with the later release extending the earlier one.

| Area | 2.1.116 | 2.1.117 |
|---|---|---|
| Agents run with `--agent` | Frontmatter `hooks:` fire | Frontmatter `mcpServers` load |
| Missing plugin dependencies | Auto-installed by `/reload-plugins` and background plugin auto-update | Installed by `plugin install` on an already-installed plugin, and auto-resolved by `claude plugin marketplace add` |

Frontmatter is the settings block at the top of an agent definition, and `--agent` runs that agent on the main thread. Both frontmatter changes apply to such main-thread sessions.

A plugin dependency is another plugin that a plugin needs. In 2.1.116, the automatic installs drew on marketplaces that the user had already added. In 2.1.117, `plugin install` no longer stopped at "already installed" when dependencies were missing, and `claude plugin marketplace add` resolved them from configured marketplaces.

Two model-related changes are listed under 2.1.117. The first concerns `/model`: a selection survives a restart even if the project pins a different model, and the startup header indicates when a project pin or a managed-settings pin is the origin of the active model. The second is a default. Pro and Max subscribers on Opus 4.6 and Sonnet 4.6 went from `medium` effort to `high`.